**I've built on LLM APIs for a while, so I'm curious about the method. How did Rocket.new get better-looking designs without changing model vendors?**

Rocket's engineers ran hundreds of experiments on what they fed the model. They adjusted three things: system prompts, context layers and research inputs. The goal was high-quality visual output from Claude Sonnet 4.5, so that the single-prompt website platform could fix its outdated-looking designs while keeping the depth it had built with Claude. Anthropic's case study on Rocket reports that the payoff came within weeks. By then, it says, Rocket was generating creative, animated and media-rich website designs with zero iterations required from the user.